Adding the web search tool to a Claude API request divides the work between the model and the API. The model, for example `claude-opus-5-6`, reads the prompt and determines when a search is needed. The API then runs those searches and hands the results to the model, and this exchange can repeat several times inside the same request. When its turn ends, the model returns a final response with cited sources.